Halfway through connecting a Google Cloud KMS key, the admin of a hotel concierge chatbot hits a gap. She has selected the workspace on the Claude Console's Data retention page, and there is no field in which to choose her key. Her organization has legacy zero data retention (Legacy ZDR).

A customer-managed encryption key (CMEK) on Claude Platform needs a workspace that retains data, so a Legacy ZDR organization has two extra actions. After selecting the workspace, she selects **Standard data retention**, and **Encryption key** appears. She picks the key and clicks **Save**, after which she must click **Accept** on the data retention terms.

The usual confirmation also applies: a checkbox stating that she has read the CMEK documentation, then **Confirm**. Attaching can't be undone, and the key can't be removed from the workspace or replaced.